The same flagged request can be answered by a fallback model in a Claude app and yet come back blocked, with no model switch, through the Claude API. The difference comes from defaults. For Claude Fable 5, Fable 5.1, and Fable 5.2, the apps re-run most safeguard-blocked requests on a different Claude model without any setup, while the API leaves that behavior inactive until it is configured. The feature with these two defaults is automatic model switching: on by default in the apps, off by default on the API.